`defaultHeaders` in `@anthropic-ai/sdk` v1, the TypeScript SDK for the Claude API, lets a client send an API key next to a gateway token. Keep `authToken` for the gateway and add the key as `X-Api-Key`:

```typescript
const client = new Anthropic({
  authToken,
  defaultHeaders: { "X-Api-Key": apiKey }
});
```

Both headers leave the client, but only one credential should arrive at the Claude API, which expects one per request. Configure the gateway to remove its `Authorization` header before it forwards anything.